`anthropic_beta_spend_limit` is a resource in the Anthropic Terraform provider, whose source address is `anthropics/anthropic`. It represents a configured spend limit, meaning a cap on metered spend for one scope and period. Two arguments are required, `amount` and `scope`, while `betas` and `period` are optional. The provider itself is public beta pre-release software.

```terraform
resource "anthropic_beta_spend_limit" "example_beta_spend_limit" {
  amount = "50000"
  scope  = { user = { user_id = "user_01WxYzAbCdEfGhJkMnPqRsTu" } }
  period = "monthly"
}
```